Long waits are the main complaint about a semiconductor lab's internal assistant, a Claude Opus 5.5 agent that runs Python on hard derivations. One option on the Claude API is showing the model elapsed time. End the task with "Time matters here: do not spend time that can be avoided, and the earlier a correct result is obtained, the better." Before every request, append a clock such as `[elapsed 252s]` to the newest `user` message.

This trades accuracy for modest speed. Anthropic tested it on September 24, 2026, on 70 internal research-level physics problems adapted from CritPt. A single agent took 7% less time at 4% lower cost on the typical problem, but scored 3.0 points lower (95% interval 0.4 to 5.6 lower). A team, meaning a lead agent able to start helpers, saw typical time move 3% or less, with no clear score change.